At a logistics company, an administrator named Tomás sends screenshots of API spending to a finance colleague every month. The colleague would rather look at the numbers herself, and Tomás wants to know what access she needs.

In the Claude Console, Usage and Cost reporting is visible to three user roles: Developer, Billing, and Admin. A user who holds any one of them can open the Usage page at platform.claude.com/usage and the Cost page at platform.claude.com/cost. The finance colleague therefore doesn't have to be an Admin, since the Billing role is enough to see both reports. The engineers who hold the Developer role can also check token counts and spending themselves. Once her role is one of those three, Tomás can send her the two addresses and stop taking screenshots.